# Questions and answers on wrapping up a forward proxy setup for Claude Enterprise MCP tunnels

**How can I tell that Anthropic accepted my tunnel's connect token?**

Look in the tunnel client's log for the text `relay authenticated`. That line is the sign of acceptance, on both Helm and Docker Compose.

**We run Docker Compose. What is the command?**

Change to the deployment directory and run:

```bash
docker compose logs tunnel-client | grep -E "relay authenticated|at capacity"
```

**Is any output from that filter good news?**

No. The pattern matches one wanted phrase and one unwanted phrase. A passing result has `relay authenticated` lines that list your route names and has no `at capacity` line at all. Any other output should be treated as a connection problem to troubleshoot.

**The log looks right. Am I finished?**

One step remains: test the tunnel with a tool call. It comes after the log check and ends the verification.

**On Helm, our forward proxy sits under `networkPolicy.egress.mcpServers`. Should it stay there?**

That entry in the chart's egress policy is temporary. After the tunnel client's `doctor` command confirms that each pod connects through the forward proxy, the proxy's IP ranges and port belong in `networkPolicy.egress.anthropic`. The forward proxy's entry then comes out of `mcpServers`, while every other entry in that setting stays as it is.

**Is the forward proxy the same thing as `mcp-proxy`?**

They are separate. The forward proxy is your network's HTTP proxy for outbound connections, and `mcp-proxy` is the tunnel stack's own proxy.